# Team conventions for writing Claude Tag domain entries

We follow these rules when adding allow or block entries to a Bundle through the Claude Tag API (beta, Claude Enterprise organizations only). Agent Proxy is the component that applies the entries.

## Rule 1: Confirm that traffic passes through a proxy

Entries act on requests that go through Agent Proxy and on nothing else. For an environment that we host, an entry does nothing unless the sessions route requests through an Agent Proxy, which can be a self-hosted one that we run.

## Rule 2: Prefer whole-host blocks

Use a block limited to methods or paths only when the full host can't be blocked. The service might expose the same action elsewhere, and Agent Proxy decrypts requests to the unblocked remainder of the host, which can make some tools fail.

## Rule 3: Anchor path patterns

`path_patterns` holds RE2 regular expressions that can match anywhere in the path. Begin with `^` to match from the start.

| Pattern | `/docs` | `/docs-old` | `/private/docs/plan` | `/docs/intro` |
| --- | --- | --- | --- | --- |
| `/docs` | Match | Match | Match | Match |
| `^/docs/` | No | No | No | Match |

## Rule 4: Keep query parameters out of patterns

The comparison uses the decoded path without its query string, so a pattern can't select requests by parameter.

## Rule 5: Don't allow what a credential already matches

If a Bundle credential matches a request, add no allow entry for it. The request would usually keep the credential, including one from a wider precedence level, but some channels can send it without one.